**Q: I assumed every resource in Anthropic's Go SDK had Delete and Update, but autocomplete shows neither for dreams. Am I missing an import?**

Nothing is missing. The beta Dreams service in the Anthropic Go SDK, which covers /v1/dreams, has five methods: `New`, `Get`, `List`, `Archive` and `Cancel`. It has no `Delete` and no `Update`.

The two actions available on an existing dream are cancelling and archiving. `client.Beta.Dreams.Cancel` sends POST /v1/dreams/{dream_id}/cancel, and `client.Beta.Dreams.Archive` sends POST /v1/dreams/{dream_id}/archive.

```go
var cancelBody anthropic.BetaDreamCancelParams
dream, err := client.Beta.Dreams.Cancel(ctx, dreamID, cancelBody)

var archiveBody anthropic.BetaDreamArchiveParams
dream, err = client.Beta.Dreams.Archive(ctx, dreamID, archiveBody)
```

Either method takes the context, the dream's ID and its own params type, then returns `*anthropic.BetaDream` plus an error.